Storing a conversation in a Claude API message thread (beta) does not cache the prompt; caching has to be requested. It also begins only when the full conversation plus `system` and `tools` has reached the minimum cacheable length, which is measured on the whole and not on the small continue request. One way to request it for every turn is a request-level setting that must stay the same from the create request onward:

```json
"cache_control": {"type": "ephemeral"}
```

That setting is the top-level `cache_control`, a fixed field of the thread.